A session `budget` in Claude Managed Agents (beta) is an object with `"type": "limit"` and a `max_list_cost` that holds `amount` and `currency`. Pass it to `sessions.create()` when the session's coordinator has dynamic workflows on. The `amount` is a string counted in cents: `"2500"` is $25 and `"500"` is $5. With the Python SDK:

```python
session = client.beta.sessions.create(
    agent=orchestrator.id,
    environment_id=env.id,
    budget={"type": "limit", "max_list_cost": {"amount": "2500", "currency": "USD"}},
)
```